**Q: I use Claude Code and have an eval suite in my repo. Which commands help tune my app's API spend, and in what sequence?**

The Claude API skill provides two. Begin with this one in Claude Code:

```text
/claude-api cost-optimize
```

It profiles where your tokens go, then applies the cost levers in order, starting with prompt caching. After that, move to the directory that holds your evaluation and run:

```text
/claude-api hillclimb
```

This second command searches for a cheaper configuration. Keep the sequence: `cost-optimize` is meant to run before the search. For a `hillclimb` result you can rely on, hold out a split of tasks that the search never reads, and repeat the baseline run before the first change.